Before provisioning any storage, the developer of a farm-equipment troubleshooting app wants to know whether it is necessary. The app sends hard diagnoses to Claude Opus 5.6 on Amazon Bedrock and routes simple lookups to a second Claude model. She is preparing Anthropic's enterprise safeguards and hopes that one answer covers both.

It takes two answers. Enterprise Frontier Safeguards (EFS), in beta on Bedrock, normally goes live only once the organization's own Amazon S3 bucket is connected. For Claude Opus 5.6, she should first find out how data retention works for that model on Bedrock. If AWS confirms that zero data retention is on for Claude Opus 5.6, that model needs no bucket.

The confirmation says nothing about the second model. She has to ask AWS about it separately before using it without a bucket.